**How can a broken eval produce a *better* score?**

*I always thought harness bugs push scores down. My Claude app's eval just posted a result far above anything we've seen, so a bug seems unlikely.*

Bugs inflate scores too. Aggregation mixups are a typical cause: report a sum where a mean was intended, and the headline can look exactly like a breakthrough while nothing has improved. These phantom results hold up until someone checks them by hand. Treat a too-good-to-be-true number as a measurement bug until a manual cross-check says otherwise. Take the per-case values from `results.jsonl`, the file of raw per-instance results, aggregate them yourself, and compare your figure with the reported one. Build that cross-check into your hill-climbing process so that catching the error doesn't depend on luck.